A freelancer has sent Olu, the communications officer at a museum, a draft for the members' newsletter. It reads well, but Olu suspects it does not sound like the museum.

He can check it with `/brand-review`, a command in Anthropic's Marketing plugin that reviews content against a brand's voice, style guide and messaging pillars. He types the command and pastes the draft:

```
> /brand-review
[paste your draft content]
```

What happens next depends on his setup. If the museum's brand style guide is configured in local settings, Claude checks the draft against voice, tone, terminology and messaging pillars. If no style guide is configured, Claude either asks about the guidelines or gives a generic review for clarity, consistency and professionalism. Since Olu's question is specifically about the museum's voice, the configured style guide is what makes the check run against the museum's own standards.